"Triage inbound customer support requests" is the sample task description Anthropic used on July 9, 2024 to show that writing a great prompt can be as simple as describing a task to Claude. A user who enters a description like that gets back a high-quality prompt that Claude has written. The feature that does this is the Anthropic Console's built-in prompt generator, which Anthropic described on that date as powered by Claude 3.5 Sonnet.